**GIFBuilder (`core.gif_builder`)**

`GIFBuilder` is the utility in Anthropic's slack-gif-creator skill that assembles frames and optimizes them for Slack. It lives in the `core.gif_builder` module. The method `add_frame(frame)` adds one PIL Image, `add_frames(frames)` adds a list of frames, and `save()` accepts the arguments `num_colors`, `optimize_for_emoji` and `remove_duplicates`:

```python
builder = GIFBuilder(width=128, height=128, fps=10)
builder.add_frame(frame)  # Add PIL Image
builder.add_frames(frames)  # Add list of frames
builder.save('out.gif', num_colors=48, optimize_for_emoji=True, remove_duplicates=True)
```